When callbacks never fire in a Zoom Windows Meeting SDK application, the Zoom plugin's quick reference lists two actions: add a Windows message loop and confirm that `SetEvent()` is called first. Setting the event listener after the SDK call is the wrong order:

```cpp
// WRONG: Set listener after
authService->SDKAuth(authContext);
authService->SetEvent(authListener);  // Too late!
```

If the symptom is instead that authentication times out, the single action listed is again to add the Windows message loop, covered in the plugin's Message Loop Guide.